**Review comments on a draft Claude Code rollout plan**

*Draft line 1: "We are Azure-native, so Claude Code goes on Microsoft Foundry."*
Agreed. Foundry is the option meant for Azure-native deployments. Please add the operating details: billing is pay-as-you-go through Azure, it is available in multiple Azure regions, and costs show up in Azure Cost Management.

*Draft line 2: "Foundry requires an API key for each developer."*
Too strong. Claude Code on Foundry authenticates with an API key or with Microsoft Entra ID. Also list its enterprise features, which are RBAC (role-based access control) policies and Azure Monitor.

*Draft line 3: "Choosing Foundry also puts Claude Code cloud sessions on our own machines."*
Incorrect. Deploying through Anthropic directly or through a cloud provider determines where model inference runs. Running cloud sessions on compute that we operate is a separate topic, handled by self-hosted environments.

*Draft line 4: "The Claude apps gateway is hosted for us and only fronts the Anthropic API."*
Both halves need fixing. The Claude apps gateway is self-hosted, so we would run it. It adds identity provider (IdP) sign-in in front of either a cloud provider or the Anthropic API.

*Draft line 5: "The alternative, Claude for Enterprise, is just Claude for Teams with more seats."*
Please correct the comparison. Beyond what Teams offers, Claude for Enterprise brings role-based permissions, domain capture and access to the compliance API. It is intended for larger organizations that have security and compliance requirements.